**We reach Claude only through cloud providers. How does an Anthropic program follow us there?**

Through a linked cloud account: an AWS account, Google Cloud project, or Azure subscription that you've proved you administer. Link one when you use Claude through AWS, Google Cloud, or Microsoft Azure and want an Anthropic program to apply there. Approval for each program is still required.

Two cases take a different route. When your own customers use Claude through your product on Claude in Microsoft Foundry, your Anthropic account team links your Foundry organization. When you want Enterprise Frontier Safeguards (EFS) or zero data retention (ZDR) on Amazon Bedrock, the link starts from AWS.